A harassment-free experience for everyone, and conduct that builds an open, welcoming, diverse, inclusive and healthy community, are the two things that members, contributors and leaders promise. The first promise holds whatever a person's race, caste, color, religion, nationality, ethnicity, age, body size, personal appearance, visible or invisible disability, sex characteristics, gender identity and expression, sexual identity and orientation, level of experience, education or socio-economic status. Both commitments make up the pledge in the Code of Conduct of anthropics/claude-code-playground, the Anthropic DevRel team's GitHub repository of Claude Code setups, skills and demos.